**I assumed `claude_tag_user_ids[]` takes a person's claude.ai user ID. Correct?**

No, it takes Slack user IDs. On the legacy Claude Enterprise endpoint `GET /v1/organizations/analytics/user_usage_report`, the `claude_tag_user_ids[]` filter selects Claude Tag (Claude in Slack) usage attributed to specific Slack users, identified by a Slack ID such as `U0123ABCDEF` rather than a claude.ai user ID.

Two kinds of usage never match the filter: usage that is not Claude Tag, and Claude Tag usage that is not attributed to a single user. Use `group_by[]=claude_tag_user_id` to break out per-user values.

```
GET /v1/organizations/analytics/user_usage_report?starting_at=2026-03-01T00:00:00Z&claude_tag_user_ids[]=U0123ABCDEF
```